An equality test on the status field fails for every control in a car-rental firm's nightly comparison, even where nobody has touched a sign-off. The logged events and the live results use different vocabularies.

In the Claude Platform Compliance API, the Security posture endpoint's `status` and an Activity Feed attestation activity's `status` pair rather than match literally. While the attestation is in effect, response `attested_completed` pairs with activity `completed`. Both `attested_accepted_risk` and `failed_check_accepted_risk` pair with `accepted_risk`. Nothing pairs with `control_failed`.

A Python lookup from response status to activity status captures this:

```python
PAIRS = {
    "attested_completed": "completed",
    "attested_accepted_risk": "accepted_risk",
    "failed_check_accepted_risk": "accepted_risk",
}
paired = PAIRS.get(entry["status"]) == activity["status"]
```

Here `entry` is one control in the response and `activity` is the stored event. Apply the test only to attestations in effect, and handle `control_failed` activities in a separate branch of the daily check.